**`New-NetFirewallRule` for Claude Code on WSL2 with a JetBrains IDE**

The `New-NetFirewallRule` command creates the Windows Firewall rule that lets Claude Code running in WSL2 connect to a JetBrains IDE on the Windows host. Run it in PowerShell opened as Administrator, and replace `172.21.0.0/16` with your own WSL2 subnet:

```powershell
New-NetFirewallRule -DisplayName "Allow WSL2 Internal Traffic" -Direction Inbound -Protocol TCP -Action Allow -RemoteAddress 172.21.0.0/16 -LocalAddress 172.21.0.0/16
```

Afterward, close and reopen both the IDE and Claude Code so that the new rule takes effect.